A new customer support agent named Tomás used his company's helpdesk app through Claude for the first time and expected to be asked for a password. No login page appeared and nothing asked him to approve the link, yet the app was connected. He asked a colleague whether he had skipped a step.

He had not. An admin at his company had turned on Claude auto-connect, a feature generally available on eligible Team and Enterprise plans. With auto-connect on, a member who has an account in a supported connected app is matched to it by email and connected the first time they use that app. There is no sign-in screen and no consent step.

Tomás was connected because two conditions held: an admin had enabled the feature, and his email matched an account that he already had in the app.